`FileID` identifies a file that Claude generated while using the Claude API's code execution tool. In the Anthropic Go SDK it is a field on each entry of `b.Content.Content`, where `b` is a result block. The same loop works for `BashCodeExecutionToolResultBlock` and for `CodeExecutionToolResultBlock`. For the bash block, confirm that `b.Content.Type` is `"bash_code_execution_result"` first, since other types are errors.

```go
case anthropic.BashCodeExecutionToolResultBlock:
    if b.Content.Type == "bash_code_execution_result" {
        for _, output := range b.Content.Content {
            fileIDs = append(fileIDs, output.FileID)
        }
    }
case anthropic.CodeExecutionToolResultBlock:
    for _, output := range b.Content.Content {
        fileIDs = append(fileIDs, output.FileID)
    }
```